Six months ago Amara, Primary Owner of a consulting firm's Claude Enterprise organization, chose to have staff sign in again every 28 days. The partners now prefer a week. She is unsure whether she must wait for current sessions to run out, or switch the limit off and on again.

Neither is necessary. The duration for Shortened session length, Claude's maximum session length setting, can be changed at any time by selecting a new value from its dropdown. Amara selects 7 days.

Moving to a shorter duration has two effects. Sessions already older than the new duration expire immediately, so a consultant with a ten-day-old session must sign in again right away. Sessions scheduled to expire beyond the new duration get their expiration shortened accordingly. The same applies when a Console Admin lowers the value in a Console account.